**What `access: "read_only"` does on a self-hosted worker**

`access: "read_only"` is a value set on a memory store resource when a Claude Managed Agents session is created. In a self-hosted environment, `EnvironmentWorker` (the Python, TypeScript or Go SDK worker) applies it by listing that store's directory in the file tools' `read_only_roots`. All attached stores, read-only ones included, also have their directories added to `allowed_roots`. With those lists in place, the agent handles memories through the ordinary `read`, `write`, `edit`, `glob` and `grep` tools.